**Look at the stack before running anything else**

Some edits to the setup command call for inspection first. With CloudFormation, that covers a changed `RoleDigest`, and a changed organization ID when the stack's name differs from the dialog's. In the stack that deployed successfully, read `BucketName` on **Outputs** and **Created time** on **Stack info**. Other organization ID changes need a rerun, adding what Terraform's message asks for if it stops over the ID. For Enterprise Frontier Safeguards (EFS, beta) customer-owned storage, correct role names and external ID come from the unedited **Connect storage** command.